**What `GET /v1/compliance/apps/artifacts/{artifact_version_id}` leaves out**

`GET /v1/compliance/apps/artifacts/{artifact_version_id}` is the Claude API compliance endpoint for artifact metadata, and its response never includes the text of the artifact. A caller receives fields such as `title`, `md5` and `size_bytes`, but no content body. Fetching the text is the job of a separate endpoint, the sibling `/content` endpoint, which returns it in a `content` field.